A summer camp's registration app fills in PDF sign-up forms using four Python scripts the developer already wrote. His instructions to Claude say only "use the scripts," which leaves the order and arguments unstated.

An Agent Skill, a folder containing `SKILL.md` and optionally a `scripts/` directory, can hold a workflow that gives the exact command for each script step. The script names here belong to the Skill's own bundle:

```markdown
**Step 1: Analyze the form**

Run: `python scripts/analyze_form.py input.pdf`

This extracts form fields and their locations, saving to `fields.json`.

**Step 2: Create field mapping**

Edit `fields.json` to add values for each field.

**Step 3: Validate mapping**

Run: `python scripts/validate_fields.py fields.json`

Fix any validation errors before continuing.

**Step 4: Fill the form**

Run: `python scripts/fill_form.py input.pdf fields.json output.pdf`

**Step 5: Verify output**

Run: `python scripts/verify_output.py output.pdf`
```

Validation has its own step ahead of filling, and clear steps like these prevent Claude from skipping it.